Archera is a platform for planning, buying and managing commitments on AWS, Azure and Google Cloud, with a connector for Claude. Its Claude marketplace listing states where the work takes place: "Everything runs in your own cloud account — no account takeover, no bulk-buy, no arbitrage." The statement is Archera's own description of how it operates.